At tax time, a rideshare driver asks Claude to pull fuel purchases from his linked card and build an Excel workbook. He also expects Claude to remember the total in later chats.

Both expectations need adjusting. Once Claude has used Personal Finance linked accounts in a chat (the feature is in beta on Pro, Max, and Ultra plans, US only), it may not be able to run code or work with Word, Excel, PowerPoint, or PDF files there. It can still show text and tables and make plain text files, so he can ask for a .csv file.

Claude is also designed not to save anything from that chat to memory or search that chat later. It leaves the chat, including its title, out of his monthly recap.